Halving the bill looked simple to the developer of a sports-statistics site: send every overnight Claude job down the cheaper, slower route. The jobs differ, though. Match recaps are ordinary cached requests, one script uses fast mode, and a season-review agent runs as Claude Managed Agents sessions.

The cheaper route is the Batch API, which takes 50% off every token of a request in exchange for results arriving at any time within 24 hours. It combines with most other cost levers on Claude Platform, and its discount covers cached tokens too. It does not combine with three things:

- fast mode
- message threads
- Claude Managed Agents sessions

The match recaps can be batched with caching left on. The script has to give up fast mode before it can be batched. The season-review agent gets no batch discount while it runs as Managed Agents sessions.